**Reps: where they pay off and where they stop**

Reps are repeated runs of each prompt in an eval of a Claude-powered app. Because model outputs differ from run to run, repeating a prompt gives a tighter estimate of the score. The payoff is greatest on a small set of cases, and reps are also worth adding whenever the budget has room. Their reach has a limit: they reduce only the noise that gets sampled again on each repeat. A generated artifact that the runner builds once and reuses for all reps keeps its full build variance.